**Briefing: the NumbersGame plugin for Claude**

NumbersGame is a bookkeeping plugin listed in the Claude plugin marketplace, at claude.com/marketplace/plugins/numbersgame. Its listing describes its purpose as "QuickBooks Online and Xero bookkeeping inside Claude," which names the two accounting platforms that the plugin works with.

**Scope of work**

Five kinds of bookkeeping work appear in the listing:

- **Month-end close**, the routine of finalizing a set of books when a month ends.
- **Book reviews**, meaning checks of the accounting records.
- **Bank feed coding**, the assignment of incoming bank transactions to accounts or categories.
- **Reconciliations**, in which the books are compared with another record, such as a bank statement.
- **Client reports**, the reports that a bookkeeper prepares for clients.

The five task names come from the listing, and the short explanations give their ordinary meaning in bookkeeping.

**Components**

According to the listing, the plugin carries out this work through two named parts. The first is the NumbersGame MCP servers, given in the plural. MCP stands for Model Context Protocol, a standard for connecting an AI application to outside tools and data. The second part is a skill, a packaged set of instructions for Claude, and its name is NumbersGame Wizard. Both parts are named as the means by which QuickBooks Online and Xero bookkeeping takes place inside Claude.